To establish context quickly at the start of each new teaching conversation with an AI assistant, an educator can reuse a saved, structured summary of their teaching situation. The AI writes it by synthesizing an earlier discussion, and the educator checks that nothing essential is missing. Lessons 2 and 3 of Claude Academy's course on teaching AI Fluency include conversations where it can be reused. This teaching context document is the final product of the Lesson 1 exercise "Mapping Your Teaching Context".